**Checking for common vulnerabilities before a commit**

SQL injection risks, cross-site scripting (XSS) vulnerabilities, flaws in authentication and authorization, insecure data handling and dependency vulnerabilities are all common patterns that a developer can check for before committing code. Claude Code does this on an ad-hoc basis from the terminal, applying a specialized prompt focused on security. Anthropic's guide to scaling agentic coding lists the practice under security review automation, and the command that starts the analysis is:

```
/security-review
```